"Which exact colors did you use on the slides?" a print shop technician asks a client who wants matching handouts. The client knows only that the deck followed a navy-and-teal look from Anthropic's theme-factory skill, which lives in the anthropics/skills GitHub repository.

The theme is Ocean Depths, and its palette has four colors. Each one has a name and a hex code, the six-character value that identifies a color precisely:

- Deep Navy: `#1a2332`
- Teal: `#2d8b8b`
- Seafoam: `#a8dadc`
- Cream: `#f1faee`

A name such as "teal" leaves the technician guessing at the shade, so the client sends the four hex codes. They are listed under the Color Palette heading of skills/theme-factory/themes/ocean-depths.md, and the Ocean Depths palette names no colors beyond these four.